Say an app allows five web searches, Claude makes four direct ones, and the response stops with `pause_turn`. The request that resumes has one search left, because it continues the same turn. Sending a request whose last message contains only `tool_result` blocks continues the turn too. Had Claude run those four earlier searches from code execution through dynamic filtering (code that filters results before they reach the context window), they would not count. This is how the Claude Messages API tallies `max_uses` on the web search tool, except for turns resumed with a resumption token in the Resumable Messages beta.